One greeting, sent from a terminal, is all a plant-nursery developer wants before wiring Claude Opus 5.6 into the shop's care-tag generator. He'd like to skip writing a program or signing a request by hand.

The latest `ant` CLI sends the message to Amazon Bedrock's `bedrock-runtime` endpoint when a region is set:

```bash
ANTHROPIC_BEDROCK_REGION=us-west-2 ant messages create \
  --model global.anthropic.claude-opus-5-6 \
  --max-tokens 1024 \
  --message '{role: user, content: "Hello, world"}'
```

`ant` does the signing, using credentials from the default AWS credential chain. The exception is when `AWS_BEARER_TOKEN_BEDROCK` is set.

Leave `ANTHROPIC_API_KEY`, `ANTHROPIC_AUTH_TOKEN`, `ant` profiles, Workload Identity Federation variables and other clouds' settings unset, because they override the region. Claude Opus 5.6 is also a Covered Model, requiring 30-day data retention unless the account qualifies for zero data retention, so check that first.